AI Fluency for students, a Claude Academy course, addresses what it treats as the fundamental question students face: how can I use AI to genuinely enhance my learning and career success without compromising my own growth and integrity? The question covers both a student's studies and the student's career.